`incident-investigate`, a skill in Anthropic's claude-tag-oncall plugin, includes a ticket path for problems that customers report. It finds the root cause from the customer's own failing case and explains it in plain language for the person who reported it. The customer reply and the fix are drafted for a person to send. The skill then follows up to closure, and tickets that remain unresolved are escalated into the open items of the rotation handoff.